A horizontal bar that starts at a low share price instead of zero takes the width `high - low` and the offset `left=low`. Vertical price markers come from `ax.axvline(x=...)`, the horizontal axis reads "Price Per Share ($)", and `plt.savefig` exports the figure with `dpi=300`, `bbox_inches='tight'` and `facecolor='white'`. These calls make up `create_valuation_football_field()`, the sample function for the football field chart of valuation ranges in Task 4 of Anthropic's initiating-coverage skill.

```python
for i, (method, low, high, color) in enumerate(
        zip(valuation_methods, valuation_low, valuation_high, colors)):
    ax.barh(i, high - low, left=low, height=0.6,
            color=color, alpha=0.7, label=method)

ax.axvline(x=target_price, color='black', linestyle='-', linewidth=2,
           label=f'Target: ${target_price}')

plt.savefig('chart_32_valuation_football_field.png',
            dpi=300, bbox_inches='tight', facecolor='white')
```